**Isn't `"drop_block"` enough after I scrub a secret?**

*I removed a token from the messages and set `prefix_mismatch_behavior` to `"drop_block"`. Requests to the Claude API succeed, so I believe cleanup is finished.*

One step remains. `"drop_block"` lets a request go through by dropping thinking blocks that no longer match the conversation, but those blocks stay in your stored history. Any of them can repeat the token, and you can neither read nor edit what's inside.

After removing a secret, personal data or injected text, delete the blocks yourself. Remove every `thinking` and `redacted_thinking` block that follows the first place the text appeared. If the text was in `system` or `tools`, remove all of them. Save the stripped history so that later requests leave those blocks out too.